`e.status_code` on an `anthropic.APIStatusError` decides how the Anthropic Python SDK's error-handling pattern treats a failed Claude API call. A value of 500 or more marks a server error to retry later; anything else is reported through `e.message`. The `APIStatusError` clause sits after specific exceptions such as `BadRequestError` and `RateLimitError`, and before the final `APIConnectionError` clause for network failures.

```python
try:
    response = client.messages.create(...)
except anthropic.BadRequestError as e:
    print(f"Bad request: {e.message}")
except anthropic.RateLimitError:
    print("Rate limited.")
except anthropic.APIStatusError as e:
    if e.status_code >= 500:
        print(f"Server error ({e.status_code}). Retry later.")
    else:
        print(f"API error: {e.message}")
except anthropic.APIConnectionError:
    print("Network error. Check internet connection.")
```